Creating a new workspace, or assigning a different existing one, solves a particular failure with programs from Anthropic in the Claude Console. The failure arises because certain programs refuse assignment to one specific workspace, although the restriction does not hold for all programs. The workspace in question is the default Console workspace, so an organization Admin who cannot get a program working there should switch to another.